**Every refresh uses up the refresh token that it carries**

Once `auth.claude.com` processes a refresh for a Linked billing customer (Claude Platform OAuth, in beta), the refresh token in that request has been replaced. If the old token arrives after 30 seconds, the connection ends and the customer must link again. Code that renews tokens therefore needs per-connection locking, a hold stored ahead of the send, no more than one fast follow-up request, and retries limited to saving the result. Anthropic's Python full refresh sample, whose main function is `refresh_connection()`, applies all four and warns against adding retries of your own.